**Keeping tokens off the command line when adding an MCP server**

An MCP server's JSON definition can include a token, and passing that JSON as an argument puts the token on the command line. Claude Code 2.1.327 added a way around this by accepting the JSON through standard input (stdin). It cannot be used from within a Claude Code session. The command is `claude mcp add-json`, given the server's name and then `-`:

```bash
claude mcp add-json <name> -
```